**Comparing default below-level profiles by grade band**

A teacher who asks for a differentiated English language arts lesson may have no diagnostic data to share. The ELA reference of Anthropic's `k12-lesson-differentiation` skill (repository anthropics/k12-teacher-skills) covers that case in rule R8. With no oral reading fluency (ORF) scores, running records, phonics screener results or exit ticket data, it directs Claude to design for the most likely below-level student in the grade band.

| Grade band | Assumed profile | What the skill tells Claude to do |
|---|---|---|
| K–2 | Phonics or decoding gaps are possible | Apply comprehension scaffolds as concurrent supports, offer read-aloud permission as a teacher-side option, and check whether a foundational literacy flag (rule R3.5) is warranted |
| 3–5 | A fluency ceiling, meaning adequate decoding accuracy with low automaticity | Prioritize fluency-supporting structures (read-aloud permission, partner/echo reading) alongside comprehension scaffolds, and use vocabulary pre-teaching as the second lever |
| 6–8 and 9–12 | Vocabulary and background knowledge gaps | Scaffold semantics and syntax first |

The clearest difference among the bands is how they treat decoding. In K–2 the reference regards a decoding gap as possible. In grades 3–5 it assumes students decode accurately enough but lack automaticity. From grade 6 onward it considers decoding likely sufficient for word recognition, and it names academic Tier 2 and Tier 3 vocabulary as the most common bottleneck. Those two labels refer to categories of vocabulary and are separate from the below, at and above tiers of the lesson.

Read-aloud permission appears in both elementary bands. It is a teacher-side option in K–2 and one of the prioritized fluency structures in grades 3–5. Grades 6–8 and 9–12 share a single default profile.